Anthropic's customer support agent guide for Claude Platform walks developers through building a customer support chatbot with Claude. The finished chatbot does three things: it answers questions about products, it keeps the conversation on topic, and it generates quotes through tool use, in which Claude sends a request to use a tool such as a quote generation API. Car insurance serves as the guide's running example.